A Ruby developer who wants a chatbot that talks to Claude and uses tools from Model Context Protocol (MCP) servers needs Ruby 3.2.0 or newer, since the Anthropic SDK for Ruby requires at least that release. An Anthropic API key and a machine running Linux, Windows or macOS complete the requirements. These are the system requirements of the Ruby edition of "Build an MCP client", the MCP tutorial for writing an LLM-powered chatbot client.